Equipment questions and loan questions at a farm machinery dealer use entirely different vocabulary, yet one shared prompt on the Claude API handles all 28 ticket types. The developer wishes each department could have instructions of its own.

A hierarchical classifier allows that. It arranges the types in a tree, with a broad classifier passing each ticket to a narrower one, and every parent path can have a different prompt. The repair branch can carry repair examples and the financing branch financing examples. Such targeted, context-specific classification can improve accuracy and handle customer requests with more nuance.

The drawback is speed: multiple classifiers can increase latency. Anthropic therefore recommends implementing the approach with the fastest model, Haiku. In the Python SDK, the developer can use one setting for every level:

```python
DEFAULT_MODEL = "claude-haiku-5-5"
```